**`allowedProviders` in Claude Code managed settings**

`allowedProviders` is a managed setting that lists the API providers an organization lets Claude Code use. Claude Code refuses a session when its provider isn't on the list, or when the session uses an endpoint that isn't pinned the way the matching entry requires. The refusal can come at startup, before a login, or when the session next contacts the API. The message opens with the permitted providers:

```text
Your organization's managed settings allow Claude Code to use: Anthropic API, Amazon Bedrock.
```